**Our Claude Desktop config has had `coworkSessionRetentionDays` in it for ages, but a colleague says the key is `taskSessionRetentionDays`. Which of us is wrong?**

Neither of you: these are two names for one key. Before Claude Desktop 19.28495.0 the name is `coworkSessionRetentionDays`. Later versions read both that name and `taskSessionRetentionDays`, so your existing entry keeps working. Devices on a version before 19.28495.0 need the older name.

Under either name, the key is the "Task retention period". In third-party mode only, it deletes tasks, with their uploads and outputs, after the set number of days without activity (1 to 3,650), while projects and memory stay. When the key is unset, no tasks are deleted.